# Worked example: a batch job on a VM calling the Claude API with SPIRE

A batch job runs as Unix user ID 1000 on a virtual machine with SPIRE Agent installed. It should authenticate to the Claude API through Workload Identity Federation by presenting a JWT-SVID, a signed token that carries its SPIFFE ID.

**Identifying the job.** SPIRE needs a registration entry for the job, as it does for any workload calling the Claude API. The entry links runtime selectors to a SPIFFE ID. Because the job is outside Kubernetes, the operator picks the host-level selector `unix:uid:1000`. Selecting with `unix:path` was also possible, but it would have meant setting `discover_workload_path = true` in the agent's unix workload attestor configuration.

**Telling Anthropic.** The operator copies the entry's SPIFFE ID into the `subject_prefix` field of the federation rule.

**Keeping the token fresh.** SPIRE Server is left at its built-in JWT-SVID lifetime of 5 minutes. A token fetched once at startup would expire during a longer run, so the job needs continuous rotation. The operator installs spiffe-helper, which refetches the token before expiry, as a system service next to the job. The same arrangement suits bare-metal hosts.

```text helper.conf
agent_address = "/run/spire/sockets/agent.sock"
# The JWT-SVID file is written under cert_dir
cert_dir      = "/var/run/secrets/anthropic.com"
daemon_mode   = true

jwt_svids = [{
    jwt_audience       = "https://api.anthropic.com"
    jwt_svid_file_name = "token"
}]
```

`agent_address` names the SPIRE Agent socket, and `jwt_audience` is the audience Anthropic expects. Joining `cert_dir` with `jwt_svid_file_name` gives `/var/run/secrets/anthropic.com/token`.

**Sharing the file.** The helper and the job are both pointed at `/var/run/secrets/anthropic.com`, where one writes the token and the other reads it.